The `web_fetch` entry of the agent toolset is where Claude Managed Agents takes its settings for web fetch, the tool that retrieves webpages and PDFs. The entry accepts `allowed_domains` (fetch only from these domains), `blocked_domains` (never fetch from these) and `max_content_tokens` (an approximate cap on fetched text). Web fetch is on by default in the toolset, where it comes without `max_uses`, `citations` or `cache_control`.